On-demand compaction in the Claude API (beta `compact-2026-09-04`) ends the effect of certain mid-conversation settings. Text instructions in `role: "system"` messages stop applying if those messages were among the ones summarized. So do `tool_addition` and `tool_removal` blocks, which add or withdraw tools partway through a conversation. The change happens at adoption, the first request that puts the `compaction` summary block in place of the summarized messages. Tool changes are the one exception: they survive when the block carries a `tool_changes` field.